A developer at a pottery-studio booking app is wiring a deployment job that creates an S3 bucket for Claude data, and she wants to know which values the job has to supply. For Enterprise Frontier Safeguards (EFS) on Claude Platform, the Terraform file `customer-bucket-setup.tf` declares six variables. Three have no default and need a value: `bucket_name`, `organization_id` and `region`. The other three fall back to defaults when omitted: `user_profile_id` is empty, `transcripts_expiry_days` is 28 and `review_expiry_days` is 2555.

Where her file comes from matters too. Anthropic publishes a copy for reading only, which must never be deployed: it has the placeholder `o-xxxxxxxxxx` where Anthropic's AWS organization ID belongs. Her job should apply the file that the Claude Console gives her.